The recommended verification paragraph for Claude Sonnet 5.5 system prompts covers changed code that can be run, built, or type-checked. For such code, the model is told to run a real check, such as the project's tests or build, before reporting the change done. The paragraph's last sentence handles the single exception:

```text
Only if no real check can run here, say which one you did not run and why instead of reporting the change as done.
```